**Q: I'm new to the Claude API. For each piece of feedback I want a category, a confidence number, some tags and the sentiment. Is that four separate calls?**

One request covers all four. Use structured outputs, which makes Claude's response follow a schema you supply, and put every field in a single Pydantic model in the Python SDK:

```python
from anthropic import Anthropic
from pydantic import BaseModel

client = Anthropic()


class Classification(BaseModel):
    category: str
    confidence: float
    tags: list[str]
    sentiment: str


response = client.messages.parse(
    model="claude-opus-5-6",
    max_tokens=1024,
    output_format=Classification,
    messages=[{"role": "user", "content": "Classify this feedback: Great product, but the delivery was slow."}],
)

print(response.parsed_output)
```

The types define what comes back: `category` and `sentiment` are strings, `confidence` is a float, and `tags` is a list of strings. All four arrive together in `response.parsed_output`.